**Q: I assume that with Jotform Sign in Claude I have to fill in some rigid setup wizard before I get a document. Is that how it goes?**

No. The Jotform Sign plugin for Claude works from natural language prompts, meaning ordinary written requests. You describe what you need in a simple prompt, and it generates an agreement, a form, or another signable document. The adjustments that follow also happen through conversation: you customize the fields, the recipients, the signing order, and the workflows by talking with Claude. For example, you might ask for a client agreement, then say in a follow-up message who should receive it and which person signs first.